**Accepting one exact command during a plugin install or update**

A run of `claude plugin install` or `claude plugin update` with `--json` can display a command. Someone who wants to accept precisely that displayed command on a later run has had an alternative to `-y` since Claude Code 2.1.271. Both plugin commands support the alternative, which is written `--accept-command <sha256>`.